**Does the Kubernetes hosting tier for the Claude Agent SDK in claude-cookbooks come with its own monitoring stack?**

No, observability is one of the stated gaps. Anthropic's README for the Tier 3 Kubernetes example, in which every session gets its own isolated agent pod, says you get no observability beyond what `OTEL_EXPORTER_OTLP_ENDPOINT` gives you for free. Whatever that setting provides is the extent of it, and anything further is yours to add.

The README puts this on the same list as the example's other omissions: a real identity provider, durable session storage, gateway autoscaling or multi-region routing, DNS-level egress control, and hardened supporting services.